**Claude wrote a great multi-agent review workflow for my branch today. Can I keep it, or do I have to describe it again every time?**

You can keep it by saving the run's script as a command. In Claude Code, a dynamic workflow is a JavaScript script that orchestrates subagents, so the saved script runs the same orchestration each time.

1. Run `/workflows` and select the run you want to keep.
2. Press `s` to open the save dialog.
3. Press Tab to toggle between the project location, `.claude/workflows/`, and the personal one, `~/.claude/workflows/`.
4. Press Enter to save.

In future sessions the workflow runs as `/<name>`, whichever location you chose. This suits any repeated process, including a review you run on every branch.